Streaming is the latency lever to apply to user-facing requests on the Claude API. With it, the reader's starting point becomes the first visible output of the response, where otherwise it would be the last. The gain is in the perceived wait more than in total duration, so it is measured by the time until the user first sees anything. One limit applies: if the model thinks first, a streamed response can still open with seconds of nothing.